A ferry-timetable assistant built on Claude Models on Google Cloud (Google managed) is moving to new buckets, for the project and for one user profile. The developer's migration notes say to use the Console Admin API key, since keys are already allowed sensitive actions in this Claude Console organization.

The notes need correcting. Two Admin API requests set encryption keys or buckets:

```
POST /v1/organizations/providers/google/projects/{project_number}/data_controls
POST /v1/user_profiles/{user_profile_id}/providers/google/data_controls
```

A Console Admin API key can send neither, even with **Allow API keys to perform sensitive actions** on, because it doesn't belong to a user or service account. An access token works, but the scopes differ: the project request needs `org:admin`, while the user profile request needs `user:developer` or `workspace:developer` instead. A tool limited to API keys can use a personal key or service account key that's scoped to the organization.